One Compliance API 429 has nothing to do with request budgets or with limits on your organization. It can appear when fetching a page of messages from a very large local session through `GET /v1/compliance/apps/sessions/local/{session_id}/messages`, whichever `order` value the request uses, and no other endpoint sends it. This is the "Server busy reading large transcripts" error, raised when too many large transcripts are being read at once.